`clear_tool_results_above_tokens`, the anthropics/commerce-agents field that enables the API's server-side clearing of old tool results, defaults to 0, which means off. The default is off because server-side context editing is in beta on every platform. For deployments that enable it, the repository's deployment guide says to use 100,000 input tokens, the API's own default trigger. Its reason is that every clearing re-reads the messages after the cleared results instead of taking them from cache.